How many records does a workplace-software vendor have to create? Its engineer is sizing a job that registers business clients with Anthropic, and the vendor offers those clients Enterprise Frontier Safeguards across several Claude-based products. He is tempted to count the clients and start.

A step comes before the count. The records are user profiles, the Claude Platform feature that lets Anthropic tell one end customer's requests apart from yours and from other customers'. If you offer end customers Enterprise Frontier Safeguards, or offer them zero data retention on certain models, you first classify each offering. The classification sets how many user profiles you need.

So the engineer lists the vendor's offerings, classifies each one, and only then calls `POST /v1/user_profiles` to create the profiles. If he is unsure about part of the product, he asks the Anthropic account team.